**Did Anthropic and Deloitte do some kind of session on updating old enterprise code? What was it about?**

Yes. It is a webinar titled "Transform Legacy Systems into Strategic Assets: Code Modernization with AI," presented jointly by Anthropic and Deloitte and available on demand. Its subject is how leading enterprises are using agentic AI to accelerate their modernization initiatives. The range of work it addresses runs from legacy COBOL migrations to microservices transformations. Featured speakers come from both companies: Siva Muthu and Phuong LeCong from Deloitte Consulting LLP, and Kia Amiri, Mahima Rupakula and Saqib Mustafa from Anthropic.